The `tool_use` stop reason is the check to make before your own code executes a tool call next to the Claude SDK tool runner (beta). In TypeScript:

```typescript
for await (const message of runner) {
  if (message.stop_reason !== "tool_use") continue;
  // Run the tool call in your own code here.
}
```

TypeScript and PHP need a second precaution for turns that stop with `schema_enforcement_failed`, the schema-mismatch stop reason on models later than Claude 5.5. Don't include such a turn in `pushMessages()` or `setMessagesParams()`. When it becomes the last message, the runner executes its tool calls.